**Q: Where do embeddings come into a Claude support chatbot, and whose embedding model could I use?**

They power Retrieval Augmented Generation (RAG), the technique of fetching relevant information for each query before Claude answers. An embedding model converts your support information into vector representations. Models from Voyage AI by MongoDB are one example.

With the information in that form, the chatbot dynamically retrieves what is relevant to the current query, and you stop including all possible context in every prompt. If a car insurance customer asks about one type of coverage, the prompt carries the material about that coverage. The result is a more scalable and responsive system. Embedding-based RAG is not sufficient for real-time information such as account balances, which calls for tool use.